Not every plugin fetch becomes a download event in the Claude API's `GET /v1/compliance/activities` feed. Suppose a member enables a plugin in Claude and a client afterwards delivers it through background sync: the feed holds `claude_plugin_enabled` and adds no second record for the delivery. Re-syncs, along with fetches made only to show the plugin's files in the browser, are likewise left out of the activity type `claude_plugin_downloaded`.